**Does reading a memory file always mean returning the entire thing, or can Claude request just part of it?**

It can request a slice. The `view` command of Claude's memory tool shows either a directory's contents or a file's contents, and for text files it may carry an optional `view_range`:

```json
{
  "command": "view",
  "path": "/memories/notes.txt",
  "view_range": [1, 10]
}
```

That request asks your client-side handler for lines 1 through 10 of `notes.txt`. The pair is `[start_line, end_line]`. An end value of `-1` means the end of the file, so `[25, -1]` covers line 25 and everything after it. Since the field is optional, your handler also has to accept `view` calls that include only `command` and `path`.